**My Claude Code prompt hook on `PreToolUse` blocks a call and then the whole turn just stops with a warning. I wanted Claude to read the reason and try something else. Possible?**

Set `continueOnBlock: true` on the hook. A prompt-based hook (`type: "prompt"`) gets a JSON decision from a Claude model, and what you saw is the default. On `PreToolUse`, `"ok": false` denies the tool call, ends the turn, and shows the deny `reason` in the chat as a warning line. With `continueOnBlock: true`, the `reason` goes to Claude as the tool error, so it can adjust and continue.

`PostToolUse` has the same option. By default the turn ends and the `reason` appears as a warning line, while `continueOnBlock: true` feeds the `reason` back to Claude and continues the turn.